An app reading a streamed Claude Messages API reply event by event sees a fixed sequence: an empty reply opens, its content blocks arrive, whole-reply details follow, and the reply closes. A content block holds one kind of content, such as text. The steps and their event names are:

1. The reply opens with empty content: `message_start`.
2. A content block begins: `content_block_start`.
3. A text block's words arrive: one or more `content_block_delta` events.
4. The block ends: `content_block_stop`. Additional blocks begin and end likewise.
5. Details such as stop reason and token count arrive: one or more `message_delta` events.
6. The reply closes: `message_stop`.